# Worked example: a long calendar staged late

This example follows the guidance that the social-content-engine skill, in Anthropic's small-business plugin, gives Claude for a content calendar of social posts for a candle business. The calendar is built on April 1st, and the owner's approval arrives on May 15th.

**Designs.** Suppose a batch holds eight Canva designs. Generating, waiting and showing each in turn would cost eight round trips; the skill describes an owner watching "a slow drip for 10 minutes." Claude instead fires all eight at once, polls the jobs concurrently, and after all finish, exports each one, checks it visually and presents the set.

**Captions.** The brief asks for a "warm, conversational" voice. The skill warns that tone tends to drift when 12–20 captions are written in one pass, and that owners spot it immediately. Post 1 reads "Our handmade candles are the perfect summer gift 🌿", but post 10 becomes "Elevate your ambiance with our artisanal fragrance collection." To prevent this, Claude fixes on 2–3 voice markers from the brief beforehand and returns to the first draft caption before writing each new one. Any caption that the owner flags as off-voice is re-read and marked as the recalibration point for the rest.

**Staging.** One post carries the time "April 30th 10:00 AM", which is now past. According to the skill, HubSpot rejects a past `scheduledAt` with a validation error, here a 400. Claude therefore compares every `scheduledAt` with the current UTC time ahead of `POST /social/posts` and asks: "The post scheduled for April 30th has already passed. Should I skip it, or reschedule it to next week?"